A Deployment that you removed while shutting down a compromised MCP tunnel in Claude Enterprise can return, because Argo CD's automated sync recreates it. That leaves two safe paths. On the first, the new tunnel takes over the existing setup: its values are entered there and the name stays, which carries no risk now that the old stack has been stopped. On the second, nothing is reused, and the Argo CD Application must be deleted.